**I've chatted with Claude at work for months. Isn't a "101" course only for total beginners?**

Existing users are one of the two audiences that Claude 101 is meant for. The Claude Academy course targets anyone getting started with Claude at work. New users get a guided path from their first message to confident daily use. People like you, who already use Claude, get a structured tour of projects, artifacts, skills, Connectors, Enterprise Search, and Research. If your months with Claude have been mostly plain chat, that tour is the part aimed at you. To try everything hands-on, note that Research needs a Pro, Max, Ultra, Team, or Enterprise plan, and Enterprise Search needs Team or Enterprise.